A developer has a generator that yields an upload piece by piece and wants to send it with the low-level HTTP methods of the `anthropic` Python client. On SDK version 1.x, the generator must avoid JSON serialisation, and that rules out `body=`, which is serialised to JSON on every `get`, `post`, `put`, `patch` and `delete` call. The argument that accepts the iterator on `client.post`, `client.put` or `client.patch` is `content=`.

```python
client.post("/v1/example", content=upload_iterator, cast_to=httpx2.Response)
```